You don't need admin access on claude.ai to tell whether a Claude Code self-hosted runner has joined its environment. The runner's own output carries the same signal as the **Cloud environments** admin page: after registration succeeds it writes a log line containing its runner ID, and polling for work starts next. In the self-hosted environments public beta (Team and Enterprise plans), the line to look for in the terminal on the host is:

```
Registered: runner_id=<runner-id>
```